A detection rule meant to fire whenever the Security posture page is turned off or on is not dependable, because the Activity Feed of Anthropic's Compliance API does not record every such switch. A rule that sorts attestation events by kind of control meets a similar gap. Whether the security control behind an attestation is automatic, manual, or information-only is not something that the Activity Feed reports.